# Decision guide: which provider path for the Anthropic Computer Use Demo?

The Anthropic Computer Use Demo lives in the anthropics/claude-quickstarts GitHub repository and runs as a Docker container holding a desktop that Claude can control. It can access Claude through three routes, and its README gives separate launch instructions for each.

**You have a Claude API key.** Run the prebuilt image, `ghcr.io/anthropics/anthropic-quickstarts:computer-use-demo-latest`, and pass the key as `ANTHROPIC_API_KEY`.

**You use Claude on Bedrock.** The same prebuilt image applies. The suggested authentication method reuses the host's AWS credentials file together with an AWS profile, through these `docker run` flags:

```bash
    -e API_PROVIDER=bedrock \
    -e AWS_PROFILE=$AWS_PROFILE \
    -e AWS_REGION=us-west-2 \
    -v $HOME/.aws:/home/computeruse/.aws \
```

If Claude 3.7 Sonnet is the model you want on Bedrock, request model access first.

**You use Claude on Vertex.** The instructions here begin with a local build in place of the prebuilt image. Run `docker build . -t computer-use-demo`, then `gcloud auth application-default login`, and start the `computer-use-demo` image with these flags, after exporting your region and project ID:

```bash
    -e API_PROVIDER=vertex \
    -e CLOUD_ML_REGION=$VERTEX_REGION \
    -e ANTHROPIC_VERTEX_PROJECT_ID=$VERTEX_PROJECT_ID \
    -v $HOME/.config/gcloud/application_default_credentials.json:/home/computeruse/.config/gcloud/application_default_credentials.json \
```

**You use Vertex with a different credential file.** The flags above rely on Google Cloud Application Default Credentials. Setting `GOOGLE_APPLICATION_CREDENTIALS` lets you use an arbitrary credential file, and the Google Cloud Authentication documentation has the details.

Whichever cloud you choose, the AWS or Google Cloud credentials need appropriate permissions to use Claude on that platform.